**What the Linear connector is used for**

The Linear connector, as described by its own Claude marketplace listing, supports four kinds of work in Linear: creating and updating issues, tracking progress, planning cycles and coordinating development tasks. The listing says these activities use "Linear's streamlined project management interface" and states their aim as "faster, more efficient workflows." Both the description of the interface and the speed benefit are the listing's claims.